To verify that tests are thorough, whether a pull request has just been created or new functionality is being added, a reviewer needs to look at behavioral coverage as against line coverage, find critical gaps, judge test quality and resilience, and check edge cases and error conditions. The PR Review Toolkit plugin in Anthropic's `claude-plugins-official` repository gives this review of test coverage quality and completeness to a dedicated agent named `pr-test-analyzer`.